Leaving a required one-value field out of a request struct still produces the right JSON in Claude API Go SDK v2 (API version `2026-10-21`), since the only possible value is marshaled automatically.

```go
// Before
anthropic.BetaManagedAgentsTextBlockParam{
	Type: anthropic.BetaManagedAgentsTextBlockTypeText,
	Text: "Hello Claude!",
}

// After
anthropic.BetaManagedAgentsTextBlockParam{Text: "Hello Claude!"}
```

Code reading responses switches from enum constants to strings, such as `case "agent.message":` in a `switch` on `event.Type`. Both edits concern the one-value `Type` field, found mostly on beta structs.